During a code review, Mei notices a cleanup job that sends a POST to a Claude API address ending in `/archive`. The author's comment says only "clean up the old one", and she wants to confirm which operation the job calls and whether new code should lean on it.

The call is Archive Tunnel, one of the organization MCP Tunnels endpoints in the Claude API. Its method and path are:

```
POST /v1/organizations/tunnels/{tunnel_id}/archive
```

The job fills `{tunnel_id}` with the identifier of the tunnel being archived, and `/archive` follows directly after it. A similar-looking path with `/certificates/{certificate_id}` before `/archive` is a different operation, Archive Tunnel Certificate. Mei checks that the job uses the shorter form, then adds a review comment: the Claude API reference lists Archive Tunnel as deprecated.